Priya runs the Linux build servers at a robotics company, and she installs Claude Code on them herself from an internal mirror. One Monday, three engineers reported that their remote coding sessions from Claude Desktop would not start, and one could not get back into a session that was already running.

Their laptops had taken Claude Desktop v6.28899.6 (2026-11-20). That release bundled Claude Code 2.1.330 and changed the Claude Code version that SSH hosts need to 2.1.330. An administrator who installs Claude Code on SSH hosts directly, or serves it from their own mirror, had to add 2.1.330 there before computers took the update. Until that version was in place, updated computers couldn't start SSH sessions on those hosts and might not reach running ones. Priya's fix was to add 2.1.330 to her mirror.